To get prompts, tool inputs and outputs, and document references from Claude for Excel, PowerPoint, Word, and Outlook into a SIEM or observability platform, an organization routes the add-ins' audit telemetry to an endpoint of its own. Retention and encryption are then decided by the organization. In Claude for M365 this is done by configuring a custom OpenTelemetry collector, also called an OTEL collector, which Claude Enterprise organizations and direct-provider deployments (Amazon Bedrock, Google Cloud Vertex AI, Microsoft Foundry, or an LLM gateway) can set up.